A field technician at a wind-farm maintenance company leaves a tablet on a train while still logged in to Claude. The company uses Claude Enterprise (claude.ai). Its lost-device script currently deletes the person from the organization, and someone invites them back afterwards, which is clumsy for an employee who still works there.

The Admin API has a narrower action, currently in beta, that signs a member out everywhere while keeping them in the organization:

```text
POST /v1/organizations/users/{user_id}/sign_out
```

The script should call this for lost devices and keep the removal call for real departures:

```text
DELETE /v1/organizations/users/{user_id}
```

Sign-out leaves membership in place, and `DELETE` ends it. Both are sent to `https://api.anthropic.com` with an Enterprise Admin API key, and as member `POST` and `DELETE` endpoints they need the `write:members` scope. The technician's user ID can be found by email through `GET /v1/organizations/users`.